**Raising MCP load evenly between two levels**

When the starting level, the ending level and the total time are known, the MCP Inspector can work out the stages in between. It divides the total seconds by the stage length and spreads the levels evenly, counting both endpoints. Load rises in stairs, never continuously, which gives every level measurement time and a row in the summary. The CLI flag is `--load-ramp <from>:<to>:<sec>`, with `--load-step-duration` as the stage length. Below, 200 workers go from 50/s to 500/s in 120 seconds, in 10 s stairs, halting once a stage's p99 tops 250 ms.

```bash
mcp-inspector --cli <server> --method tools/call --tool-name search \
  --tool-arg query=mcp --load --load-ramp 50:500:120 --load-step-duration 10 \
  --load-step-by rate --load-concurrency 200 --load-max-p99 250 --load-stop-on-breach
```